A bike shop owner's developer is writing an agent that checks stock, looks up supplier lead times and proposes reorders. As a workaround for forgotten logic, he makes the agent write notes to itself and pastes them into each new message.

Thinking on the Claude API, in which Claude reasons before responding, covers this need. An agent built with thinking can reason between tool calls, weighing a stock result before the supplier lookup, and keep its reasoning from one turn to the next. The reasoning arrives in thinking blocks, which the application sends back to the API. Which earlier blocks stay in the context depends on the model, so he should check that for his choice.

New thinking is billed as output tokens, and kept blocks are billed as input tokens. Prompt caching bills those earlier turns at the cache read rate, which differs by model.